`$runner->pushMessages()` takes over a turn of the tool runner (beta) in Anthropic's PHP SDK. The runner normally executes the tools that Claude requests; with this method, your code supplies the assistant message and the tool results in its place:

```php
$runner->pushMessages(
    ['role' => 'assistant', 'content' => $message->content],
    ['role' => 'user', 'content' => $toolResults]
);
```

One condition decides whether the function is stopped: `$toolResults` must contain a `tool_result` for every call. With only the assistant turn pushed, the tools still run.